**How one Claude tool call can receive more than one `tool_result`**

Normally a call gets a single result right away. A custom tool that runs slowly can instead be handled asynchronously on the Claude API: the application responds before the work is done, then delivers the output in a further `tool_result` block in a subsequent message. The initial block is not exempt from ordering and has to sit directly after the `tool_use` message. The optional field on `tool_result` that enables this pattern is `status`.